To have Claude Cowork read account files where they already sit and save the finished brief beside them, gather the files in one place on your machine. A folder called `Accounts / Northwind` might hold `last-call-notes.docx`, `northwind-10K-FY25.pdf` and `account-plan.docx`. Pointing Claude at that location makes it the working folder, which serves as both the input and the destination for the brief.